A `project_tag_key` object describes one reporting category in the Claude Enterprise project tags beta, and three of its fields matter for later tagging work:

* `key` is the name to send when setting or removing a claude.ai project's tags, for example `cost_code`.
* `id` is what to send when adding a value to the tag key's list, for example `tkey_011CApj74oBi3YEPAowfXi4W`.
* `allow_any_value` tells which values a project can take.

All three come back when you list the organization's tag keys through the Admin API.